**Preserved thinking: model coverage**

Preserved thinking currently covers these models on the Claude API:

- Claude Fable 5.2 and Claude Fable 5.1
- Claude Mythos 5.2 and Claude Mythos 5.1
- Opus 5.5 and later
- Sonnet 5.5 and later
- Claude Haiku 5.5

For each of them, the API verifies that a replayed `thinking` block still matches the conversation that produced it. Integrations built on any model in the list should treat history as append-only, adding new content at the end and leaving what was already sent unchanged.